**Our research agent on Claude runs a long time and users stare at a blank screen. Is that a reason to change the thinking setup?**

Yes. Long agent tasks in which users can't tell what's happening are one of four situations where adjusting thinking, Claude's reasoning stage before an answer, makes sense on Claude Platform. The other three are:

- You want to see how Claude arrived at an answer.
- Hard questions are getting shallow answers.
- You're paying for more reasoning than routine requests need.

By default the response leaves out the text of the thinking. In the Messages API, setting `display` to `"summarized"` inside `thinking` fills each thinking block with a readable summary, and thinking titles give you a short status line to show while Claude thinks.